`vault_ids` shows up as an update parameter in the SDK for Claude Managed Agents (beta), but its presence there does not make it usable. The API rejects a session update that includes it, with the message "Not yet supported". Vault IDs are references to MCP credentials, and the field is create-only. A session gets its vaults at the moment it is created, so they belong in the create request and not in `sessions.update()`.